An auditor can read a harness and a grader from first line to last, since both are code. Hundreds of test cases in a Claude API eval call for a different approach, and going through them one by one is the wrong one. The work is split instead: a script checks every case, a stratified sample gets a close read, and an LLM auditor reviews cases individually. This split is the three-tier case-set audit.